Feeding the output of one Claude run into the input of the next was a direction that an Anthropic seller turned product manager was exploring in mid-2026. These chained workflows moved his work further toward agents, after earlier tools for drafting emails and preparing for calls. As of Anthropic's article dated June 5, 2026, that person, Jared Sires of the go-to-market team, was experimenting with such chains and with the Agent SDK.